**Array in Claude's JSON output has only one item**

*Odd one: my input has several records, but the array in Claude's JSON ends after the first. Each item finishes with a notes field. Any idea?*

The notes field is a likely cause. In JSON outputs on the Claude API (responses constrained by a JSON schema), an array can stop after one item when each item's last property is long free text, such as a note.

Make two changes to the item schema. First, mark the free-text property as required, allowing `null` if some inputs might not have it. Second, list a short required property after it, so that the long text is no longer the last property in each item.